Claude Mythos 5.2 and Claude Mythos 5.1 support compaction with preserved thinking, the beta that lets thinking blocks stay valid in turns kept after an API-written summary, on three platforms only. Those are the Claude API, Claude Models on Google Cloud (Google managed), and Microsoft Foundry (hosted on Anthropic). Neither model is listed for Amazon Bedrock, Claude Platform on AWS, or Microsoft Foundry (hosted on Azure).